`agent_with_overrides` is one of the three forms that the `agent` field accepts when a session is created in Claude Managed Agents (beta). It names a stored agent by `id` and replaces parts of its configuration, such as `model`, `system`, `tools`, `mcp_servers` or `skills`. These overrides are session-local. The agent resource, which is the persisted and versioned object at `/v1/agents`, stays unmodified, and no new agent version is created.

```python
session = client.beta.sessions.create(
    agent={
        "type": "agent_with_overrides",
        "id": agent.id,
        "model": "claude-opus-5-6",
    },
    environment_id=environment_id,
)
```

In this Python example, only the new session receives the model override.